When one tool use matches rules in more than one Claude Code permission array, the more specific rule doesn't automatically win. A narrow allow rule loses to a broad ask rule, so the tool use prompts, and both lose to a matching deny rule, which blocks it. The reason is the fixed evaluation order: Claude Code checks `deny` rules first, `ask` rules second and `allow` rules last, and it stops at whichever rule matches first.